# Creating, canceling and archiving dreams in Python

A dream, represented in the Anthropic Python SDK by the type `BetaDream`, is canceled with POST /v1/dreams/{dream_id}/cancel and archived with POST /v1/dreams/{dream_id}/archive. A new one is made with POST /v1/dreams, and an existing one is read with GET /v1/dreams/{dream_id}. Each of those four requests yields a `BetaDream`, whereas GET /v1/dreams yields a `SyncPageCursor[BetaDream]`. The beta methods that send them are `cancel`, `archive`, `create`, `retrieve` and `list` on `client.beta.dreams`.

```python
dreams = client.beta.dreams   # client is the SDK client
dreams.cancel(dream_id)     # BetaDream
dreams.archive(dream_id)    # BetaDream
dreams.create(**params)     # BetaDream
dreams.retrieve(dream_id)   # BetaDream
dreams.list(**params)       # SyncPageCursor[BetaDream]
```